**Writing $25.00 as a session spend cap**

A $25.00 cap on a Claude Managed Agents session is written `"2500"`, and a fifty-cent cap is written `"50"`. The figure counts whole cents, is sent as a string rather than a number, and is refused if it contains a fraction of a cent; this design means no floating-point rounding is ever applied. No currency other than USD is allowed. In the beta Managed Agents API (`managed-agents-2026-04-01`), this value is the `amount` key of the budget's `max_list_cost`:

```json
{"type": "limit", "max_list_cost": {"currency": "USD", "amount": "50"}}
```